After moving to a newer SDK or `ant` release, a team that routes Claude API traffic through its own gateway may start seeing 401 errors. One cause is the header that the gateway inspects. Releases whose default API version is `2026-10-21` put the key in `Authorization: Bearer`, with Microsoft Foundry clients as the exception. An intermediary limited to `X-Api-Key` misses the key in those requests. The remedy is on the gateway side: make it read the `Authorization` header.